Which groups of sub-transactions deserve a TRES Finance rollup rule, the kind of rule that merges repetitive ledger activity into a single daily or monthly entry? Five considerations decide it: whether the rule would claim a meaningful share of its group, whether an optional narrowing filter would help, which interval fits, what existing rules already cover, and whether rules overlap. Claude records the reason behind each combination it picks. These instructions come from the analysis strategy of tres-rollup-rules, a skill in the TRES Finance plugin for Claude Code.